A legal operations specialist takes over a setup that was stopped partway. He opens the saved settings file and needs to work out how far it got. In the employment-legal plugin (anthropics/claude-for-legal), the `cold-start-interview` skill specifies what Claude writes when a user pauses the interview. Claude writes a partial configuration to `~/.claude/plugins/config/claude-for-legal/employment-legal/CLAUDE.md`, with this comment at the top:

```
<!-- SETUP PAUSED AT: [section name] — run /employment-legal:cold-start-interview to resume -->
```

The comment names the section where the interview stopped and the command that resumes it. Unanswered fields carry `[PENDING]` markers, which are distinct from `[PLACEHOLDER]` markers. A file with `[PLACEHOLDER]` markers and no pause comment indicates a template that was never completed, while the pause comment tells Claude to offer to resume from that section.